Identical-looking strings stopped matching in a print shop's order assistant. The model calls a tool with a string holding the footer text for a job, and the shop's code looks that string up among saved templates by exact comparison. Since the move from Claude Haiku 3.5 to Claude Haiku 5.5, some lookups find nothing.

An invisible character at the end explains it. Claude 4.5 and later models, Claude Haiku 5.5 among them, keep trailing newlines in tool call string parameters. Code coming from Claude Haiku 3.5 or Claude Haiku 3 that matches those strings exactly has to allow for the newline.

In Python, the handler can strip it from both sides before comparing:

```python
def same_footer(from_tool, saved):
    return from_tool.rstrip("\n") == saved.rstrip("\n")
```

The unstripped value stays available for any step where the newline matters.